**`BetaBrowserRefTarget`**

`BetaBrowserRefTarget`, defined in the Claude platform's beta Messages API, identifies an element on a web page by reference. It has two fields:

```
type: "ref"
ref: string
```

The `ref` string, for example "ref_7", is returned by a prior `read_page` or `find` result. A reference is scoped to the tab that produced it, and it becomes stale after navigation or a major re-render.